A lab assistant submits simulations to a shared compute cluster. One job is lost in the queue and never reports back. Claude has already finished its reply, and the developer's process sits idle all night expecting an outcome.

With async tools on the Claude Messages API, the application answers a slow call with `status: "running"` and sends the outcome later. The API keeps no connection open during the wait and measures no timeout. After Claude ends its turn with calls running, the application should set its own limit on how long to wait, longer than its slowest tool takes. When the limit passes, it ends the calls with a `failed` result. The `content` starts with the job ID, adds any unsent output, and ends with `This tool call was stopped before it finished. Its outcome is unknown.` Stopping the work itself is up to the application's code.